**One of my latency changes sets effort per message. Can I reuse the same effort values when I run it on other Claude models?**

Don't copy them across unchecked. In a measured latency search, each combination of changes runs on several configurations, where a configuration is one choice of model, effort level and thinking setting. The sweep that produces those configurations lists the effort levels model by model, using the ones each accepts. So when a combination includes per-message effort, reset it to the levels each configuration itself accepts before running that combination on your eval.